**`/claude-for-msft-365-install:debug`**

`/claude-for-msft-365-install:debug` is the command for diagnosing custom manifest deployment of the Claude for Microsoft 365 add-in, the stage where most issues surface.

```text
/claude-for-msft-365-install:debug
```

It helps when the add-in does not appear, when users see old configuration after an update, and when sign-in fails. Admins can also run it to sideload and validate a manifest locally before a tenant-wide upload.